A veterinary clinic chain's appointment-reminder agent keeps its drafts in sessions that nobody has touched lately. The developer's workaround is to send each one a "still there?" chat message so that the files don't age out.

A self-hosted Claude Managed Agents server has a dedicated way to do this. An administrator resets a session's idle time by sending it an update session request that contains no changes. The request goes to every session that is idle or `paused`. It matters because a session past its idle limit can lose `/workspace`, the volume that holds its files, soon after its agent is unpaused.

Timing counts when the agent has been paused. Let its status move from `pausing` to `paused` first, and then send the empty updates immediately before the unpause request.